`GITHUB_TOKEN` and `ANTHROPIC_API_KEY` are the two environment variables marked secret in the Long-Horizon Coding Agent Demo, Anthropic's archived autonomous agent that builds full-stack applications from GitHub issues. `GITHUB_TOKEN` is required, and it is fetched from AWS Secrets Manager at runtime. `ANTHROPIC_API_KEY` is conditional: only local runs need it, and runs on Bedrock do not.